**Byte-level watchdog: default timeouts**

The byte-level watchdog is a Claude Code timer that aborts a streaming response when no bytes arrive on the wire. SSE keep-alive pings count as bytes. On the direct Anthropic API its default timeout is 180 seconds. The default is 300 seconds on Claude Platform on AWS, in a Claude apps gateway session, through a custom `ANTHROPIC_BASE_URL`, and on Amazon Bedrock, where the watchdog is opt-in with `CLAUDE_ENABLE_BYTE_WATCHDOG_BEDROCK=1`.